**Q: How should retrieved chunks plus summaries be formatted into one context string for Claude?**

The Claude Cookbook retrieval augmented generation (RAG) guide, published July 2, 2024, shows one way in its Python function `retrieve_level_two(query, db)`. It calls `db.search(query, k=3)` on the summary-indexed vector database, then wraps each result's chunk heading, text and summary in `<document>` tags and concatenates them.

```python
def retrieve_level_two(query, db):
    results = db.search(query, k=3)
    context = ""
    for result in results:
        chunk = result["metadata"]
        context += f"\n <document> \n {chunk['chunk_heading']}\n\nText\n {chunk['text']} \n\nSummary: \n {chunk['summary']} \n </document> \n"
    return results, context
```

Two values come back: the raw search results, and the concatenated context string with one `<document>` block per retrieved chunk.